The ClickFunnels connector for Claude uses OAuth as its method for establishing the connection between Claude and a user's ClickFunnels account. Its listing in the Claude marketplace pairs that point with a statement about credentials: "no passwords or API keys are shared with Claude." Both points appear in the listing's description of access and security.